**The `.gitignore` inside `CLAUDE-SECURITY-<timestamp>/`**

The `CLAUDE-SECURITY-<timestamp>/` report directory is the only change that a Claude Security plugin scan in Claude Code makes to your checkout. It comes with its own `.gitignore`, which stops a stray `git add` from pulling a report into a commit. Some packaging and deploy tools don't read that file, so move report directories elsewhere while you package or deploy. If you want a report in your history as an audit trail, delete that single `.gitignore` and commit the directory.